On Monday's demo, a grant-writing assistant drafted a budget file for a nonprofit. The user's next message was "now add a travel line to it," and Claude found no such file.

The assistant relies on the code execution tool, through which Claude runs commands and edits files in a sandboxed container on the Claude API. By default, each request gets a new container. The follow-up therefore started in a fresh environment, while the budget file sat in the earlier one.

Container reuse solves this. A Messages API response that uses the tool includes a top-level `container` object with an `id`. The app should store that ID with the conversation and pass it back on the next request, which then runs in the same container where the file was written. When the app passes no earlier ID, as with an unrelated user's new conversation, the request runs in a new container.